**In the plugin-dev multi-component review example, the agent is the part that checks naming and formatting, isn't it?**

No, that job belongs to the skill. The `complete-review.md` example command in the plugin-dev command-development skill for Claude Code splits the review between two components. In Phase 2, the code-quality-reviewer agent examines code structure and organization, error handling patterns, testing coverage and documentation quality. In Phase 3, the coding-standards skill validates naming conventions, code formatting, best practices adherence and framework-specific patterns:

```markdown
**Phase 3: Standards Check (Skill)**
Use the coding-standards skill to validate:
- Naming conventions
- Code formatting
- Best practices adherence
- Framework-specific patterns
```

Naming and formatting therefore sit in the standards check, while the agent's deep review handles structure, error handling, tests and documentation.